**Q: Already approved for CVP. Adding a new AWS account. Reapply?**

No new application is needed. Each Claude organization needs its own Cyber Verification Program (CVP) application, but adding a cloud account to an organization that's already approved isn't a new organization.

Two actions are required:

1. In the Verification Portal, link the cloud account to the same Anthropic organization that holds the approval.
2. Turn on your organization's CVP tier for the new account.

The second step is easy to miss, so do both. The same applies to a Google Cloud project or an Azure subscription. A different Claude organization would have to submit its own application.